**To be safe, should I strip the warm-up down to just the system prompt?**

*I derive my Claude API pre-warm from a real adaptive-thinking request and planned to delete every option.*

Stripping everything goes too far. Keep `thinking` and `effort`, because both are rendered into the prompt and different values can write a cache entry your real requests never hit. Remove `stream: true`, `output_config.format`, and any `tool_choice` of `{"type":"tool"}` or `{"type":"any"}`; with `max_tokens: 0`, each of those triggers `invalid_request_error`. In Python, with example values:

```python
client.messages.create(
    model="claude-opus-5-6",
    max_tokens=0,
    thinking={"type": "adaptive"},      # kept from the real request
    output_config={"effort": "high"},   # effort kept, no format
    system=[{
        "type": "text",
        "text": SYSTEM_PROMPT,
        "cache_control": {"type": "ephemeral"},
    }],
    messages=[{"role": "user", "content": "warmup"}],
)
```